**Why Safety Case reads may be missing from Google Cloud audit logs**

If reads like `GET /v1/compliance/review/items/{id}` do not show up in audit logs for Claude Models on Google Cloud (Anthropic managed), check which log type is enabled. Responses to a Safety Case through the `respond` route are written to Admin Activity logs, but the compliance read routes go elsewhere. Their destination is Data Access logs, which start disabled and have to be switched on before those reads are recorded.